Rosa runs IT operations for a logistics firm and keeps a hand-edited spreadsheet of every time someone sets, changes or removes a monthly cap on Claude usage credits. Rows go missing whenever an admin forgets to tell her.

The Claude Compliance API activity feed, `GET /v1/compliance/activities`, already records these changes. A new spend limit appears as `extra_usage_spend_limit_created`, a changed one as `extra_usage_spend_limit_updated`, and a removed one as `extra_usage_spend_limit_deleted`. Rosa can request only those three types:

```
GET /v1/compliance/activities?activity_types[]=extra_usage_spend_limit_created&activity_types[]=extra_usage_spend_limit_updated&activity_types[]=extra_usage_spend_limit_deleted
```

All three carry `spend_limit_id`, the tagged ID of the spend limit, so she can group events into one history per limit. The field is optional and nullable, so her script needs to handle events without it. It should also keep paging until `has_more` is `false`.